When a sampled model simply answers in words, whether right away or after it has received tool results, the MCP client sends back an assistant message with a single text block and the stop reason `"endTurn"`, meaning the turn ended naturally. For a question about the capital of France, the reply reads:

```json
{"role": "assistant", "content": {"type": "text", "text": "The capital of France is Paris."}, "model": "claude-3-sonnet-20240307", "stopReason": "endTurn"}
```

In Model Context Protocol schema 2026-07-28 this object is a `CreateMessageResult`, the deprecated (SEP-2577) result type of `sampling/createMessage`.